**Why a system message failed while the agent waited on a tool**

A Claude Managed Agents (beta) session has paused for a tool call, you send `system.message` to add system-level context, and the API refuses it. Pairing the event with a `user.message` fails too. Either put it after a tool result event within one request, or resolve the pending tool events first. Sessions with async tools, which the agent calls from scripts that it writes, differ: they can take a `user.message` followed by a `system.message`. These rules apply while the session is idle with the stop reason `requires_action`.